Adding a credential to an existing Claude Managed Agents vault on Claude Platform on AWS creates something, but `CreateVault` is the wrong IAM action for `POST /v1/vaults/{id}/credentials`. Any write to a credential counts as a change to its vault: creating it, updating it, archiving it with `POST /v1/vaults/{id}/credentials/{id}/archive`, or deleting it. The action for all four is `UpdateVault`. To list credentials at `GET /v1/vaults/{id}/credentials` or read one at `GET /v1/vaults/{id}/credentials/{id}`, the principal needs `GetVault`.